# How to add a detector to the fraud-detection skill in anthropics/healthcare

The fraud-detection skill, part of the healthcare plugin in Anthropic's anthropics/healthcare GitHub repository, screens claims with deterministic detectors. Each detector is one JavaScript file.

**1. Create the file.** Name it `scripts/dNN-<slug>.js` and export an object of this shape, in which `link` is optional:

```
detector = {id, tier, scheme, label, cat, needsJudgment, link?, run(claims, ctx)}
```

**2. Skip registration.** `registry.js` discovers the file by itself, and SCHEME, LINKS, NEEDS_JUDGMENT and COVERED_SCHEMES are derived automatically. `screen.js` writes the detector roster into the meta of `referrals.index.json` for the sandboxed workflows.

**3. Read reference data from DuckDB.** Detectors, `source-row.js` and anything that gets cited go through `query()` in `duck.js`. The lookup is exact and indexed, and it returns one row instead of requiring a 50 MB grep. Grepping raw files is an option for the Discovery and Synthesize agents, which may also run `duckdb … -c "DESCRIBE t; SELECT * LIMIT 5"` for the same discoverability at far fewer tokens.

**4. Check how the table is keyed.** Code-keyed tables (mue, ptp, pfs, aoc, coverage) use real HCPCS and ICD-10 codes and pull straight from DuckDB. The `leie` and `revoked_providers` tables are keyed by NPI, the provider identifier. At `buildContext()` time, the payer's own exclusion and credentialing rows from the `*_overlay` tables in `corpus.duckdb` are merged onto `ctx.leie` and `ctx.revoked`. `source-row.js` takes D3 and D10 rows from those merged Maps, not from the public `reference.duckdb`.

**5. Make the manual edits.** There are only three: the ROW_SPECS in `source-row.js` (if the detector has a citable reference-table row), the grid in `ARCHITECTURE.html`, and a table row in `REFERENCE-DATA.md`.